**Trading 3.0 points for 7% less time**

Three points of score (95% interval 0.4 to 5.6 lower) bought a 7% time cut and a 4% cost cut on the typical problem in Anthropic's internal set of 70 research-level physics problems. That result is for one Claude Opus 5.5 agent at `medium` effort. A lead agent that could start helpers saw no clear score shift, and its typical time changed by at most 3%. The intervention was a "time matters" sentence in the task plus a clock showing elapsed seconds, such as `[elapsed 252s]`, on each request.